Developer API keys on Claude Platform have one of two scopes: a single workspace or the whole organization. A workspace is a subdivision of the organization for a project, environment, or team, and a key scoped to one can access only the resources inside it. A key scoped to the organization works differently. You send a workspace ID header on every Claude API request to choose the workspace.